Duplicates, wrong entries and copies of what the repository or chat history already holds are three things to keep out of an agent's notes. Claude Fable 5, which performs particularly well when it can record and reference lessons from earlier runs, can be told to avoid all three and to explain why each lesson mattered. The instruction that does so is the suggested memory prompt:

```text
Store one lesson per file with a one-line summary at the top. Record corrections and confirmed approaches alike, including why they mattered. Don't save what the repo or chat history already records; update an existing note rather than creating a duplicate; delete notes that turn out to be wrong.
```